Isolation behavior and instruction following are separate checks in the enterprise evaluation of Agent Skills. Isolation behavior asks whether a Skill works correctly on its own, and a Skill that references files that don't exist in its directory fails it. Instruction following asks whether Claude follows the Skill's instructions accurately. Skipped validation steps or use of the wrong libraries are examples of failing that second check.